Autocomplete shows nothing when a developer on a podcast-transcript search product starts typing the setting for parallel batch jobs in her Python editor. She has begun drafting her own dictionaries and classes for the setting and for the progress events that her dashboard will display.

Those hand-written definitions aren't needed. The feature is dynamic workflows in Claude Managed Agents (beta), where an agent writes a workflow and runs it across many agents. The Claude SDK release that adds it ships types for the `multiagent_20261001` block, named `BetaManagedAgentsMultiagent20261001Params` in both Python and TypeScript, along with a type for every `workflow_run.*` event. For Python, that means SDK version 1.13.0 or later, so an older install, including any 0.x project, has to be upgraded first. After the upgrade, this argument to `client.beta.agents.create` is covered by the SDK's own types:

```python
multiagent={"type": "multiagent_20261001", "workflows": {"type": "enabled"}},
```